"Cheaper means dumber" is the working assumption at a startup whose app drafts replies to tenants for landlords. The team has frozen all cost work for fear of worse replies.

Only some cost changes on the Claude Platform carry that price. Cost and intelligence form a frontier where one buys the other, and developers choose the model, the effort level and the architecture for each request, so a workload can sit almost anywhere on it.

The levers come in two kinds. Free wins move a workload toward the frontier by cutting spend at the same quality: prompt caching, token hygiene, a prompt audit against the running model, and batch processing for work that can wait up to 24 hours. Only tradeoffs move a workload along the frontier: model choice, effort, output caps and session budgets, an elapsed-time clock, and multimodel architectures. The startup can begin with the free wins.